Before sprint planning, a QA lead wants backlog analysis to arrive in a shape the whole team can scan in a meeting, with reasons attached to the items at the top. She is looking for a way to write that requirement into a plugin agent's instructions.

The example `ticket-analyzer` agent in Anthropic's create-cowork-plugin skill, found in the knowledge-work-plugins repository, ends its prompt with an "Output Format" part. It asks for a table with five columns, Ticket, Type, Effort, Dependencies and Priority, and shows the skeleton directly:

```markdown
**Output Format:**
| Ticket | Type | Effort | Dependencies | Priority |
|---|---|---|---|---|
| ... | ... | ... | ... | ... |

Followed by a brief rationale for the top 5 priorities.
```

After the table comes a brief rationale for the top 5 priorities. She can copy this block into the body of her own agent file.